**`verdict`, `if`, and `override` on a Claude Approvals rule**

`verdict` is a map on a rule in `.claude/approvals.yml` that sets what Claude does with a pull request and who has to approve it. `if` holds a condition, `true` by default, and the rule applies only while that condition is true. `override` is a list of other verdicts, each one under its own condition. In this Claude Approvals rule, two people are needed, or one while Claude's review reads `pass`:

```yaml
  - purpose: "A change takes two people. When Claude's review passes, one is enough and Claude approves."
    paths: ["**"]
    verdict: { claude: comments, seats: 2 }
    override:
      - { if: "claude/code_review = pass", verdict: { claude: approves, seats: 1 } }
```